**For sign-off on our Claude eval's inputs, I wrote a paragraph saying the coverage looks reasonable. Will that do?**

It falls short in two ways. First, the reviewer should see the actual inputs, not a summary, because the approval depends on their having read the cases. For a normal-sized set that means all of them; for a set well past a hundred, it means a stratified sample backed by programmatic checks. Second, "looks reasonable" gives the reviewer nothing to verify. Observations about the set should be quantitative: counts, named cases, measured scores. "12 of the 40 inputs are refund questions, and cases 7 and 31 include an attached file" is the kind of statement to write.